**Linking two Linear issues with the GraphQL API**

*Q: How do I mark one Linear ticket as blocking another, or flag it as a dupe?*

Use the `issueRelationCreate` mutation, which links two issues. Its input names the issue in `issueId`, the other issue in `relatedIssueId`, and the kind of link in `type`. The API reference of the linear-api skill, in the Linear plugin of the anthropics/claude-tag-plugins GitHub repository, lists four values for `type`: `blocks`, `duplicate`, `related` and `similar`. Your two cases correspond to `blocks` and `duplicate`.

```
issueRelationCreate(input: {issueId, relatedIssueId, type})
```